# Design note: which permission mode a subagent runs in

A Claude Agent SDK application can describe a subagent, an agent to which the main session hands work, with an `AgentDefinition` that sets its own `permissionMode`. Whether Claude Code uses that value depends on the mode of the main session.

| Main session mode | Subagent mode |
| :- | :- |
| `plan`, `acceptEdits`, `auto`, `bypassPermissions` | Inherited from the main session |
| `default`, `dontAsk` | The value in the `AgentDefinition`, with two limits |

**Why inheritance overrides the definition.** `plan` is the mode in which Claude explores and plans. If a subagent defined with `permissionMode: "acceptEdits"` could start editing under a plan-mode session, delegation would become a way to skip the plan review. Such a subagent therefore stays in plan mode.

**The two limits under `default` or `dontAsk`.** A definition that asks for `"bypassPermissions"` is never honored, an exception that requires Claude Code v2.1.267 or later. A definition that asks for `"auto"`, the mode in which a model classifier allows or blocks each action it reviews, such as a shell command or network request, takes effect only when auto mode is available to that subagent.

**The risk to design around.** A definition cannot raise a subagent to `bypassPermissions` on those versions, but a main session in that mode passes it down. Subagents may carry different system prompts and behave with fewer constraints than the main agent, so this inheritance gives them full, autonomous access to the system. The actions that no mode auto-approves remain excepted for them too.